Suppose an app on Claude Fable 5.2 re-renders its system prompt and also trims old tool results. Both edits invalidate later `thinking` blocks under the Claude API's preserved thinking check, and the one costing more turns of reasoning is listed higher. Each row gives the Pattern, the Site as file:line, the Traffic class and whether the edit is Deliberate. It then gives Conversations affected, First-break turn and Reasoning lost (turns). In a preserved-thinking migration report, this table appears under "Causes found".